**Handing an existing thread to the tool runner**

Your code holds an SDK helper for a Claude API message thread (beta), and you want the SDK's beta tool runner to work on that same thread. Ask the thread for the runner. Go calls `thread.NewToolRunner(tools)` and C# calls `thread.ToolRunner(tools)`. TypeScript and Java use `thread.toolRunner()`, PHP uses `$thread->toolRunner()`, and Ruby uses `thread.tool_runner`. The Python call is:

```python
runner = thread.tool_runner()
```